While setting up `mcpdo` on a new machine, Anneli notices a file called `mcpdod.token` that she never created. She wonders whether she skipped a step and should have supplied a secret herself.

She skipped nothing. `mcpdo`, the experimental MCP client in `@modelcontextprotocol/inspector`, talks to a background daemon, `mcpdod`, that holds its connections. The environment variable `MCP_INSPECTOR_DAEMON_TOKEN` is the IPC (inter-process communication) token that `mcpdo` presents to the daemon or uses to start it. When the variable is unset, the `mcpdo` command that starts the daemon generates a token, and the daemon publishes it to `mcpdod.token`. The token is kept in the directory given by `MCP_INSPECTOR_DAEMON_DIR`.

Running `eval "$(mcpdo private)"` sets the variable for a shell that gets its own daemon. The token governs who can command the daemon; it doesn't restrict what a connected server can do.